**I mapped `attested` to "someone edited an existing attestation" in my lookup table, and `accepted_risk` to "fixed." Right?**

Both labels are wrong. In a Security posture activity from the Compliance API Activity Feed, the `action` value `attested` means an attestation was recorded for a security control that had none before. An attestation is a person's recorded statement about a control, so a label like "attestation recorded where none existed" fits.

The `status` value `accepted_risk`, shown as Accepted risk, is far from fixed: the control is not in place, and the organization accepts that risk. An activity combining the two for `directory_sync_enabled` therefore says that the control had no attestation, and someone recorded one accepting the risk of the control not being in place.